**Q: I have some feedback on the Zoom skills for Claude, but I'm not really a pull request person. Is there another way to get it heard?**

Yes. The partner-built Zoom plugin, found at `partner-built/zoom-plugin` in the GitHub repository anthropics/knowledge-work-plugins, has a `CONTRIBUTING.md` file with guidelines for contributing to the Zoom Developer Platform Agent Skills. It names three routes, and only one of them is a pull request with improvements. You can also raise an issue on GitHub for a bug, a gap or an enhancement idea. The third option is to post feedback and improvement suggestions for the skills on the Zoom Developer Forum at devforum.zoom.us.